KPI cards, chart panels and the data table all look like the same white card because four declarations are shared among them: a white background, an 8px corner radius, `padding: 20px 24px` and `box-shadow: 0 1px 3px rgba(0, 0, 0, 0.08)`. The radius comes from `--radius: 8px`, and a companion variable, `--gap: 16px`, supplies spacing in the layout. This styling is specified by the `/build-dashboard` skill in Anthropic's Data Analyst plugin.

```css
.chart-container {
    background: var(--bg-card);
    border-radius: var(--radius);
    padding: 20px 24px;
    box-shadow: 0 1px 3px rgba(0, 0, 0, 0.08);
}
```